**Q: I keep seeing MailerLite mentioned alongside Claude. What is that, and what would I use it for?**

MailerLite is listed in the Claude marketplace as a plugin, under the tagline "Turn Claude into your email marketing assistant". According to the listing, connecting Claude with MailerLite gives you your own email assistant, which you can use to build email, analyze campaign performance, manage subscribers and more. The listing says all of this is done with natural language prompts, meaning you describe what you want in ordinary words. Those capability claims come from the listing itself. The page also carries an "Add to Claude" link and names the tools the plugin provides.